Sandboxes can end up next to other workloads in a Kubernetes cluster when the RuntimeClass for `runc`, the standard container runtime, omits its node placement rules. That matters in self-hosted Claude Managed Agents because agents' commands under `runc` share the node's kernel. The part to keep is `scheduling`, shown here:

```yaml
scheduling:
  nodeSelector:
    cma.anthropic.com/sandbox-node: "true"
  tolerations:
    - key: cma.anthropic.com/sandbox-node
      operator: Equal
      value: "true"
      effect: NoSchedule
```